Three deployment options sit on the whiteboard at a podcast network that wants a long-running agent to draft show notes: Anthropic's service, the network's Amazon Bedrock account, or its own servers. The producer asks for one price formula covering all three.

No single formula does. Claude Managed Agents is billed on two dimensions, tokens and session runtime: tokens at the model's rates, and runtime at $0.08 USD per session-hour while the session's status is `running`. On Amazon Bedrock, AWS bills Claude Managed Agents usage, and those listed rates don't apply. For self-hosted Claude Managed Agents, pricing comes from your Anthropic account team. The network can calculate the first option from tokens and running hours, but it must look to AWS billing for the second and contact its account team for the third.